Requests from the Claude Platform CLI can travel through the Google Cloud gateway, with the CLI renewing the Google access token as needed. This is how `ant` works with Claude Models on Google Cloud (Anthropic managed), provided no API key, auth token or profile named with `--profile` overrides it. The setup consists of a Google sign-in through `gcloud` and two variables that name the project and the `wrkspc_...` workspace:

```sh
gcloud auth application-default login
export ANTHROPIC_GOOGLE_CLOUD_PROJECT=my-project
export ANTHROPIC_GOOGLE_CLOUD_WORKSPACE_ID=wrkspc_...
```